**What the `claude plugin eval` JSON result contains**

The JSON result of `claude plugin eval`, saved as `aggregate-result.json` or printed with `--json`, holds more than the handful of fields a gating script usually reads, such as `aggregates.overallScore`. It also carries the suite configuration, the definition of every grader (each pass/fail check in the Claude Code plugin's suite), and per-run grader results together with their explanations and evidence.